Leaf versions determine which event fields the Access Transparency transparency log (beta, Anthropic's Compliance API) protects. A leaf is the serialized form of an event in the log, and a leaf version includes a particular set of fields. A served field that no leaf version includes, such as `workspace_uuid`, is not covered by the log's proofs. When a field is added to events later, it becomes covered only once a leaf version includes it.